Source Management is a skill in Enterprise Search, a plugin in Anthropic's knowledge-work-plugins repository where every searchable company tool is an MCP connection. The skill has four duties. It knows which MCP sources are available, guides the user to connect new ones, manages source priority, and handles rate limits. It is one of three skills that power the plugin's search.